The `retry-after` header, which tells a client how many seconds to wait before trying again, is absent from the HTTP 429 that the Claude API sends once an organization has reached its usage tier's monthly spend cap. A short wait fixes nothing in this case. Requests resent by hand fail, the SDK's automatic retries fail as well, and both go on failing until the organization's access resumes.